**Q: I run a small shop and I'm nervous about a wrong price ending up in a post. Am I right that the canva-creator skill isn't supposed to fill in prices from memory?**

You're right. The skill, which ships in Anthropic's small-business plugin, says a price in a caption comes from the value your connected storefront returns or from the approved brief, and never from memory.

That rule sits in its asset inventory, where Claude lists what is available for each social post. The list covers text from the brief (product names, offer copy, taglines, pricing), product image URLs read from the connected storefront during the pre-flight checks, photos already in Canva (found with `GET /v1/assets`) or on your disk, and, on Canva Enterprise, brand kit colors and fonts.